**Worked example: a language tutor whose instructions change halfway through**

Consider a tutoring app on the Claude Messages API that uses Claude Opus 4.8. Its opening prompt holds about 1,500 tokens of lesson material, and after forty turns the app must tell Claude to reply only in Spanish.

*Is the prompt long enough to cache?* Yes. When Claude Opus 4.8 launched on May 28, 2026, prompt caching accepted prompts from 1,024 tokens upward, a lower floor than on Claude Opus 4.7.

*Where does the new instruction go?* Mid-conversation system messages, launched the same day without a beta header, allowed a `role: "system"` entry after a user turn inside the `messages` array on Claude Opus 4.8. Placement rules restricted where it could sit. The roles near the end of the array read:

```text
user, assistant, user, system   <- "Reply only in Spanish"
```

Delivering the change this way preserved prompt cache hits during the long session.

*How does the app check the cache?* Cache diagnostics entered beta on May 13, 2026. With the `cache-diagnosis-2026-04-07` beta header, the request included this fragment:

```json
{ "diagnostics": { "previous_message_id": "<previous message ID>" } }
```

The API then reported a `cache_miss_reason`, which explained the point where the cached prefix diverged from the previous turn.

*How much of the output was thinking?* From May 27, 2026, responses carried `usage.output_tokens_details.thinking_tokens`, the number of billed output tokens that were extended thinking, with no beta header needed. The tutor streams its replies, so it reads that breakdown from the final `message_delta` event, the only streaming event that carried it.